When a fallback model takes over partway through a Claude Messages API response, the interrupted text may be started over rather than carried on. That restart is the behavior when Resumable Messages is turned on. A related limit concerns resumed requests: one that picks up after the server timeout, or after reaching `max_tokens`, isn't passed to a fallback model. Both points describe how Resumable Messages combines with server-side fallback, the beta feature that retries refusals through the `fallbacks` field.